**I run a small Shopify store myself, so I assumed Shop by Razorpay only reaches Shopify shops. Is that right?**

No, the reach Razorpay describes is wider than Shopify. Its Claude marketplace listing says Shop by Razorpay lets users shop across thousands of Indian D2C (direct-to-consumer) brands in one integration, and that this spans Shopify, Fynd and other commerce-platform stores. Shopify and Fynd are the two platforms named, while the rest are grouped as "other commerce-platform stores." The count of "thousands" of brands is Razorpay's own claim, and the point of the single integration is that one connection covers stores built on these different platforms.